Changing an existing Workload Identity Federation (WIF) federation rule through the Claude Admin API is done with the `POST` method, and fetching that single rule is done with `GET`. The two operations share one path on `https://api.anthropic.com`, with the rule's `fdrl_...` ID filled in as `rule_id`: `/v1/organizations/federation_rules/{rule_id}`. A federation rule is what lets JWTs from an issuer mint tokens acting as a service account.